**Q: Goodnotes on the Claude marketplace has three tools, correct? Names?**

Correct. The Goodnotes listing in the Claude marketplace shows three tools:

- `draw_svg_image`
- `generate_mermaid_diagram`
- `create_markdown_text_document`

The names line up with the three capabilities that the listing describes. It says Goodnotes creates custom vector graphics and illustrations from SVG code, generates structured diagrams from Mermaid syntax, and renders markdown content as formatted rich text documents. All three serve the purpose given in the listing, which is converting AI conversations into editable Goodnotes files.